**Side effects of renaming a mid-conversation `wait` tool**

An online tutoring app grades long coding assignments in the background. Early in a session, it used a `tool_addition` block to give Claude a break timer named `wait`. That custom tool replaced the wait tool required for async tools, so the developer must rename it or remove the block, and he asks what the edit disturbs.

In the Claude Messages API, this fix edits a `system` message. If that message has already been sent, the edit invalidates the prompt cache from that point on. It can also fail the prefix check for thinking blocks that come later in the conversation.

On a message thread there is one more step: the conversation has to be replayed in a new create request. Naming the timer something like `break_timer` before the message is first sent avoids the edit.